Tenants of a property management company report repairs through a Claude support chatbot. To show replies early, the developer made the browser ask the company's FastAPI service twice a second whether more text was ready, and the chat window updates in jerks.

Server-Sent Events (SSE) fit this link between server and browser. SSE allows responses to be streamed from the server to the client in real time, which gives a smooth, interactive experience when working with large language models (LLMs) such as Claude. It is one of three characteristics suggested for the HTTP service around a support chatbot, next to caching and context retention.

For the tenant to see text progressively, the rest of the chain has to stream as well. The service uses the Anthropic Streaming API to get a streaming response, and the front end handles the incoming chunks and displays each one when it arrives.